To stop CLAUDE.md instruction files from reaching an agent built on the Claude Agent SDK, first decide how much should go. If all CLAUDE.md files should be turned off, set the environment variable `CLAUDE_CODE_DISABLE_CLAUDE_MDS=1`. If the user or the project settings source should be dropped, together with the CLAUDE.md that belongs to it, omit `'user'` or `'project'` from the `settingSources` option.